The Claude Customer Support Agent quickstart is, according to its README, a prototype provided on an "as-is" basis in pre-release, beta or trial form. It is not intended for production use, may not be suitable for production or mission-critical environments, and may contain bugs, errors or inconsistencies. No warranties or guarantees of any kind are provided, expressed or implied. Support may be limited or unavailable, use is at one's own risk, and the developers are not responsible for issues, data loss or damages resulting from its use.